The "Fast Decision Tree" in the Zoom plugin's Web Component View runbook maps symptoms of a broken Zoom Meeting SDK integration to the causes worth checking. Its first branch covers 401 or signature errors, which it traces to backend signature claims, time skew, or an app credentials mismatch. The signature in question is the Meeting SDK signature/JWT generated on the backend. The plugin is a Claude plugin in Anthropic's knowledge-work-plugins repository.